Oyelaran maintains a chatbot for a travel agency that runs on two clouds. His configuration file holds one model name, `anthropic.claude-opus-5-5`, copied from the Amazon Bedrock setup. Now he is adding a step that measures prompt length on Google Cloud and plans to reuse the same string.

The step relies on Claude's Token Count API (beta reference), which counts a Message's tokens without creating it. The two platforms write the model ID differently in their documented requests. Amazon Bedrock uses the `anthropic.` prefix, while Google Cloud (Google managed) uses the plain ID in the request body:

```
Amazon Bedrock:                "model": "anthropic.claude-opus-5-5"
Google Cloud (Google managed): "model": "claude-opus-5-5"
```

Oyelaran stores a separate model value for each platform and sends `claude-opus-5-5` to the Google managed `count-tokens:rawPredict` endpoint.